Subtitle editors at a film-localization studio asked for a glossary lookup in one rush job. The developer added that tool when starting the job's session, and the assistant promptly lost every other tool it normally used, while its prompt and model stayed as before.

This follows from how Claude Managed Agents treats an `agent_with_overrides` object, which changes an agent's configuration for one session. A field that is omitted is inherited from the referenced agent version, which is why the prompt and model survived. A field that is given a value replaces the agent's value entirely, with no merging, so a one-item `tools` list left exactly one tool. List the new tool together with every existing one the session still needs (Python SDK):

```python
session = client.beta.sessions.create(
    agent={
        "type": "agent_with_overrides",
        "id": agent.id,
        "tools": existing_tools + [glossary_tool],
    },
    environment_id=environment_id,
)
```